**`MessageParam` and variable roles in the Anthropic Python SDK v2**

`MessageParam` in the Python SDK v2 is a union with one type for each Claude API message role. A dict whose `role` is a variable able to hold more than one role matches none of those types. This affects type checking only. Build the dict for one role at a time:

```python
def to_message(role: Literal["user", "assistant"], text: str) -> MessageParam:
    if role == "user":
        return {"role": "user", "content": text}
    return {"role": "assistant", "content": text}
```